**Q: Writing a strict schema for `resource_details` on Access Transparency events. Can I hard-code `type` to "message" and require `id`?**

Loosen both. In an `anthropic_access` event from the Compliance API Activity Feed, `resource_details` names the content that Anthropic personnel viewed:

```json
"resource_details": { "type": "message", "id": "msg_1234ABCD" }
```

- `type` is an enum whose only current value is `message`, but it's extensible for future resource types, so accept values you don't recognize.
- `id` identifies the accessed content and is a string or null.
- `parent` would identify the content's parent, such as the conversation that contains a message. It's currently `null` or omitted until resources with parents are supported, so handle both forms.